Each night a podcast archive submits episode transcripts to Claude's Message Batches API for summaries. Its developer is sketching a job that would resubmit the work whenever the service holding the company's encryption key has an outage.

Most of that job isn't needed. The workspace on Claude Platform uses a customer-managed key (CMEK), a key kept in AWS KMS, Google Cloud KMS or Azure Key Vault that Anthropic uses to encrypt the data. One path to CMEK is Enterprise Frontier Safeguards, in beta. If the key management service is unreachable, the Message Batches API does the retrying for you, continuing until the key is available or the batch expires.

Expiry is therefore the limit to plan around: her priority is restoring access to the key management service before the batch runs out. Messages API calls differ, returning a 503 with code `cmek_key_unreachable` that the caller can retry.